**Making screen reader mode permanent in Claude Code**

Someone who always wants the Claude Code CLI's plain, labeled output can record that choice in the settings file. A flag lasts one session and an environment variable covers sessions in a terminal, while the settings entry is the permanent method. On Claude Code 2.1.181 or newer, open `~/.claude/settings.json` and add the entry that enables screen reader mode, `axScreenReader`:

```json
"axScreenReader": true
```